**Server-side fallbacks and the client-side fallbacks middleware**

Server-side fallbacks on refusal gained support in version 0.108.0 of the Anthropic Python SDK, released on 2026-06-09, the release that also added `claude-mythos-5` and `claude-fable-5`. Version 0.108.0 included a client-side fallbacks middleware as well. That middleware was meant for API providers that do not support server-side fallbacks.